Elena's sales-operations agent updates records in a CRM and posts to a ticketing system. Her first version put both services' API keys in the container's environment variables, right where the agent runs its shell.

When hosting the Claude Agent SDK, tool credentials should be kept out of the agent's environment. The recommended pattern is a proxy for outbound calls. The agent makes its call to the CRM without holding the key, the request leaves the container, and the proxy then injects the API key before the request continues to the service. The work is split in two: the agent makes the call, and the proxy adds the credential.

Elena deletes the two keys from the container's environment, stores them with the proxy, and routes the agent's outbound tool calls through it. The CRM and ticketing endpoints still need to be reachable, now by way of the proxy.